Rosalind runs a small data team and wanted a colleague to read through the debugging conversation she'd had with Claude Code that morning. She reached for the link and got nowhere. Before blaming her browser, she should know where sharing a Claude Code cloud session or Remote Control session can break down.

There are two reasons a session can't be shared in the first place. Her organization may have turned sharing off, or the server may refuse that particular session. A third kind of trouble shows up later: a link she already sent can stop opening after the fact. So Rosalind's first question is which of these she's facing. A block on the whole organization, a refusal of this one session, and a link that worked yesterday but not today each have different causes and different fixes.